A litigator who needs a first draft of a statement of facts or an argument, written in house style and faithful to the case theory, can ask Claude to "write the statement of facts", "draft the [section]" or produce an "argument section on [issue]". In Anthropic's claude-for-legal repository on GitHub, those requests go to a skill that aims to cite each fact, check each case and connect each argument to the theory. That skill is `brief-section-drafter`, part of the litigation-legal plugin, and it also runs directly as `/brief-section-drafter` with an argument like 'statement of facts' or 'argument II'.